A client's email needs an answer within the hour, and Darnell, a freelance-heavy agency's account manager, is still waiting for IT to approve the Claude add-in's access to his mailbox. He has started drafting the reply by hand.

He does not have to wait. On the Claude for Outlook setup screen, "Continue without mailbox access" lets him use Claude right away on the email he has open. The trade-off is that features that look beyond that email, namely triage, search, and free/busy lookups, stay off until the mailbox connection works.

When he is ready to connect later, Darnell goes to the message box in the Claude pane and finds the row with the + button. The warning button in that row offers two choices if he skipped the "Connect your mailbox" screen: "Connect" and "Copy link".